A graduate student named Tunde builds a headless bot, a program with no display, to record his lab's remote seminars using the Zoom Video SDK for Linux. To keep the process alive he ends `main` with a loop that sleeps and repeats. The program keeps running, yet none of his event callbacks ever fire.

The Zoom plugin's video-sdk/linux skill, part of the anthropics/knowledge-work-plugins repository, explains this symptom. According to the skill, the SDK requires a GLib main loop, because while/sleep loops don't dispatch SDK events. Tunde's delegate, the object that implements the event callbacks, therefore hears nothing. The application must use `g_main_loop_run()` instead, so he replaces his sleeping loop with that call. For more on this requirement, the skill points to its Common Issues guide at `troubleshooting/common-issues.md`.